A reminder script at a cooking school nudges instructors to open their Claude invitation, but it also pesters chefs who joined months ago. The script fetches every invitation and messages each address it finds.

Without a filter, the Admin API's `GET /v1/organizations/invites` returns a Claude Enterprise organization's invites in all three states together, `pending`, `accepted` and `expired`, with the most recent first. The `statuses[]` query parameter narrows the list. Outstanding invites alone come from:

```
GET https://api.anthropic.com/v1/organizations/invites?statuses[]=pending
```

To include more than one state, pass the parameter once per state. A report on everyone who has not accepted, including people whose invite lapsed, would use:

```
GET https://api.anthropic.com/v1/organizations/invites?statuses[]=pending&statuses[]=expired
```

The reminder script should use the first form. Its Enterprise Admin API key needs the `read:members` scope.